**Worked example: reading the spend summary after a denial**

An administrator denies a spend limit increase request through the Claude API's beta organization API and gets back a `BetaSpendLimitIncreaseRequest`. Part of its `spend_summary` field reads:

```json
{
  "amount": "50000",
  "currency": "USD",
  "period": "daily",
  "period_to_date_spend": "12050.5"
}
```

The field is either null or a `BetaSpendSummary`, which is the per-member effective-limit report row from `GET /spend_limits/effective`. Besides the four fields shown, the row has `actor`, `auto_raise`, `scope`, `source` and `spend_limit_id`.

Start with `currency`. It holds the ISO 4217 code of the organization's billing currency and sets the unit for both money fields. Here it is USD, whose minor unit is the cent.

Next comes `period`, the period for which the row reports its effective limit and spend. Both figures here belong to the daily period.

The `amount` field is the effective limit, written as a non-negative integer decimal string in the minor unit. The value `"50000"` is 50,000 cents, or $500.00.

The `period_to_date_spend` field shows what the member has spent so far in the current period, also in the minor unit. The value `"12050.5"` is 12,050.5 cents, or $120.505. Fractions of up to three decimal places are possible because metered usage is not rounded to whole cents. Subtracting leaves 37,949.5 cents under the daily limit.

Two other values would change the reading. Had `amount` been `null`, no limit would apply for the daily period, yet a different period might still cap the member, since each period resolves independently. Had `period_to_date_spend` been `"0"`, it could have meant that the spend reading was temporarily unavailable.